**Q: I'm using the Python Claude Agent SDK with some tools I wrote and some built-in and MCP tools I didn't. How does the Arcjet plugin guard each kind?**

The skill for this in the Arcjet plugin for Claude is `integrate-arcjet-guard-claude-agent-sdk-py`, which integrates Arcjet Guard into the Python Claude Agent SDK. It handles the two kinds of tool differently. Tools you authored with `@tool` are wrapped with `guard_tool`. Built-in and MCP tools that are left unwrapped are covered by `guard_hooks`, applied on `PreToolUse`. The skill also uses `guard_hooks` for `UserPromptSubmit`, which is the inbound side. So `guard_tool` goes on your own functions, while `guard_hooks` serves both `UserPromptSubmit` and `PreToolUse`.